**Capping tool runner iterations in your language**

To bound Claude's automated tool-use loop, you set an iteration limit on the tool runner, a beta helper in Anthropic's SDKs, and the identifier depends on your language. Go developers write it capitalized as `MaxIterations`. Java code calls the method `.maxIterations()`. Both PHP and C# use the camel-case form `maxIterations`. The remaining SDKs with a runner (Python, TypeScript and Ruby) use the snake-case name `max_iterations`.